**Fine-tuning Claude for legal summaries: what's the workflow?**

*Short version, please.*

Fine-tuning trains Claude on a custom dataset that matches your summarization needs. It has four steps:

1. **Identify errors.** Collect cases where Claude's summaries were inadequate.
2. **Curate a dataset.** Compile those cases, with each original legal document alongside your corrected summary.
3. **Perform fine-tuning.** Retrain the model on the dataset, which adjusts its weights and parameters.
4. **Improve iteratively.** Keep adding new examples where the summaries underperform.

The first two steps produce the training data, the third changes the model, and the fourth turns the process into a feedback loop. At present you can fine-tune Claude only through Amazon Bedrock.